**Q: Code review flagged my request object as "the wrong `MessageCreateParams`". The class name is spelled correctly and I'm calling `client.Beta.Messages`. What does the reviewer mean?**

The Anthropic C# SDK for the Claude API defines two classes with that exact name, so correct spelling doesn't tell you which one you have. Your reviewer is looking at the namespace. A beta-endpoint call made through `client.Beta.Messages.*` has to be built with the `MessageCreateParams` in `Anthropic.Models.Beta.Messages`. The one in `Anthropic.Models.Messages` is what `client.Messages.*` calls need.

Check the `using` line at the top of your file. For your beta call it should be:

```csharp
using Anthropic.Models.Beta.Messages;
```

If you later switch that call to the non-beta `client.Messages.*` path, change the import to `Anthropic.Models.Messages` at the same time.